**Could someone give a concrete case where thinking between tool calls changes Claude's answer?**

Here is a made-up inventory case. A user asks whether product MUG-7 will sell out before a reorder lands. Claude thinks, calls `get_record` for MUG-7, and sees a stock of 140 with weekly sales of 20, 35 and 61. Supplier SUP-2's lead time is 2 weeks.

Thinking only once, Claude looks up the supplier immediately and answers that stock should last the 2 weeks. With interleaved thinking, which is reasoning after tool results, Claude first notes that sales are climbing, so an average would be too low. After seeing the lead time, it reasons that 2 weeks of this growth need more than 140 units and answers that MUG-7 is likely to sell out in the second week. The case is an illustration and not a measured result for any model version.